Fix tracking in Claude Security (beta, Enterprise plans) closes findings, the vulnerabilities that its scans report, as code gets repaired. When the code a finding points to changes, Claude re-checks that finding and marks it fixed once the check confirms the fix. Automatic re-checking is not the only route, because users can always mark a finding as fixed manually in the UI.